**Spend limits and Rate limits pages on Claude Platform on AWS**

**Spend limits** and **Rate limits** are Claude Console pages available on Claude Platform on AWS, and each shows the limits it is named for. The Admin role adds an action to both. On **Spend limits**, an Admin sets monthly limits for the organization and for its workspaces. On **Rate limits**, an Admin requests higher limits. Invoicing is separate from these pages and is managed by AWS Marketplace.